In a restaurant-booking agent written in Java, the reservation function occasionally gets invoked with unusable arguments. The developer had left out validation, believing the SDK's helper would filter out every broken call while streaming.

The Claude Java SDK's tool runner, the helper that executes Claude's tool calls, treats two kinds of broken call differently under `toolRunner.streaming()`. A call that was cut off by `max_tokens`, the request's token limit, is skipped. A call whose input is invalid JSON is run anyway.

Since the runner does the invoking, the place to check the input is inside the tool. The reservation function should begin by confirming that the values it needs, such as the date and party size, are present and usable, and decline to book when they are missing. The rest of the setup stays as it is: `toolRunner.streaming()` keeps yielding one `StreamResponse` per turn.